Accuracy and cost per classification are two metrics for evaluating a Claude ticket-routing classifier, and each needs a threshold. One example pair is:

- **Accuracy:** 95 percent, out of 100 tests.
- **Cost per classification:** a 50 percent reduction on average, across 100 tests, compared with the current routing method.

The first is an absolute target, while the second is measured against whatever routes tickets today. Both figures are illustrations of thresholds that a team might set.